An event, in the vocabulary of Claude Managed Agents (beta), is a message exchanged between your application and the agent. Three examples show the range of the term: user turns, tool results and status updates. Events form one of the feature's four core concepts, next to the agent (model, system prompt, tools, MCP servers, skills), the environment and the session.